**Splitting work between app and infra teams: which browser toolset protections live in SDK configuration?**

Three of the six safety steps do. The browser toolset (beta, in Anthropic's Python and TypeScript SDKs) applies the URL policy for `navigate`, the confinement of uploads and downloads, and the `confirm` approval gate. It does so through the policies and the callable that you pass, so your app team still has to supply them.

The other three belong to your driver (the code that operates the browser) and your deployment. Request interception goes in the driver. Egress policy goes on the container. Isolating the browser host means a dedicated container or VM for each session. The SDK doesn't perform any of those three for you.